Used to digging through the wrapper object around paged results, a developer on a genealogy research tool starts writing an expression that opens the wrapper first and then loops over the records inside.

On a list command in Claude Platform's `ant` CLI, that step is unnecessary. The GJSON path given to `--transform` runs against each item individually, not against the pagination envelope, which is the wrapper she had in mind. She writes the path as if looking at one agent:

```bash
ant beta:agents list --transform "{id,name,model}" --format jsonl
```

Each agent (a beta resource) comes out as one JSON line with just those three fields:

```jsonl
{"id": "agent_011CYixHhtUP...", "name": "Coding Assistant", "model": "claude-opus-5-6"}
```

The exception is `--format raw`, which applies `--transform` to the envelope rather than to each item.